**Q: We sell a meeting-summary tool, and heavy accounts burn through far more Claude usage than light ones. Could each company just cover its own consumption?**

Linked billing is built for that arrangement. With it, a customer pays for the Claude usage inside your product through their own Claude organization. The customer approves your app, and once linking is complete Anthropic can bill their organization for the requests your back end makes for them. Two limits matter for your planning. The customer needs a Claude organization that pays Anthropic directly, so check that before offering it to an account. Also, Linked billing is a feature of Claude Platform OAuth, which is a beta service that can change and might not be suitable for production use.